A long-running MCP tool can tell the client how far along it is. In Python, per the server-capabilities reference of the `build-mcp-server` skill, that looks like this:

```python
async def long_task(ctx: Context) -> str:
    for i in range(100):
        await ctx.report_progress(progress=i, total=100, message=f"Step {i}")
        await do_step(i)
    return "Done"
```

A TypeScript handler reads `extra._meta?.progressToken` and, only if it is defined, sends `notifications/progress` with `progressToken`, `progress`, `total` and `message`. Reporting is silently skipped when the client supplied nothing to report against. What the client has to put in the request's `_meta` is a `progressToken`.